At an engineering firm, developers host their own Claude Code plugin catalogs on the company's GitHub Enterprise Server. Marcus, the platform administrator, wants to trust everything on that server without listing each repository.

A `hostPattern` entry in the managed allowlist `strictKnownMarketplaces` fits a GitHub Enterprise Server or GitLab host where developers create their own marketplaces. It is a regular expression that Claude Code tests against the host of `github`, `git`, and `url` sources:

```json
{
  "strictKnownMarketplaces": [
    { "source": "hostPattern", "hostPattern": "^github\\.example\\.com$" }
  ]
}
```

Marcus should keep the `^` and `$` anchors. The pattern matches anywhere in the hostname, so an unanchored version would also accept longer hostnames that merely contain the same text. A `github` source always counts as `github.com`, so this pattern doesn't match sources of that type.